Up to 12 hours is how long a token from certain AWS calls can keep working outside Claude Code's self-hosted Agent Proxy, since it stays valid until it expires. Even a read-only policy for Amazon S3, AWS CodeArtifact, or Amazon ECR can permit calls that hand one back. Unless sessions require those calls, leave them out when writing the policy for the proxy's AWS identity. The proxy also offers a best-effort block, off until you enable it, for ECR, CodeArtifact, S3 Access Grants, and S3 Express token calls: the `credentials` type.